A Claude API error body has three parts: `error.type`, `error.message` and `error.details`. Inside the last of them, `error.details.error_code` names the specific failure. The rules that the Claude SDKs share, recorded in the CLAUDE.md file of anthropics/anthropic-sdk-typescript, require that every error for an API response exposes all four of these values, whichever class the error belongs to.